Before writing code that configures a fan-out agent on Claude Managed Agents (beta), check the installed SDK release: on Python, the types for dynamic workflows need 1.13.0 or later. A release that includes the feature describes this block with a built-in type:

```python
multiagent={"type": "multiagent_20261001", "workflows": {"type": "enabled"}}
```

It also types every event whose name matches `workflow_run.*`. Relying on those definitions is the recommended approach in both Python and TypeScript. For the block above, the type to look for in either language is `BetaManagedAgentsMultiagent20261001Params`.